Margin reasonability flags in the 3-statement-model skill of Anthropic's anthropics/financial-services repository label suspicious margins as ERROR, WARNING or FLAG. A Gross Margin below 0% is an ERROR, with the instruction to review COGS (cost of goods sold). A Gross Margin above 80% is a WARNING to verify revenue/COGS. An EBITDA Margin below 0% is a FLAG for operating losses, and an EBITDA Margin above 50% is a WARNING that the figure is unusually high.